**`max_list_cost`: raising and lowering a session's cap**

`max_list_cost` is the cap inside a Claude Managed Agents session budget. `sessions.update` can raise or lower it as often as needed, with one condition: it must stay above the list cost the session has already consumed. A value at or below that cost is rejected with a 400 error. Removing the budget differs, because it is a one-way door. The Python example (`anthropic>=0.121.0`) sets the cap on an existing `session` to $5.00, since `amount` is in cents.

```python
BETAS = ["managed-agents-2026-04-01"]
client.beta.sessions.update(
    session.id,
    budget={"type": "limit", "max_list_cost": {"currency": "USD", "amount": "500"}},
    betas=BETAS,
)
```